Claude Mythos models have uneven cloud coverage for effort, the parameter that trades response thoroughness against token efficiency. Claude Platform on AWS and Microsoft Foundry (hosted on Azure) list no Claude Mythos model at all. By contrast, Claude Mythos 5.2, Claude Mythos 5.1 and Claude Mythos 5 are all listed on Claude Models on Google Cloud (Anthropic managed), Claude Models on Google Cloud (Google managed) and Microsoft Foundry (hosted on Anthropic).